**Wording for failed replacements**

*Need two error strings for Claude's text editor tool: one for when the search text is ambiguous, one for when it's absent. Suggestions?*

A `str_replace` call to `str_replace_based_edit_tool` can miss in both of those ways, and each gets reported in a `tool_result` block with `"is_error": true`. When the old text occurs in several places, state the count and ask for more context:

```json
{
  "type": "tool_result",
  "tool_use_id": "toolu_01A09q90qw90lq917835lq9",
  "content": "Error: Found 3 matches for replacement text. Please provide more context to make a unique match.",
  "is_error": true
}
```

When it occurs nowhere, keep the same block and set `content` to "Error: No match found for replacement. Please check your text and try again." Both strings are examples of appropriate messages. The block travels in the `content` array of a `user` message, and `tool_use_id` is the `id` of the call that failed.